A contractor joins a mobile app team whose repository turns on in-session vulnerability reviews for everyone through a checked-in settings file. She would rather work without them, but she worries that removing them will dirty a shared file and change her teammates' setup once she commits.

Claude Code handles this case for the security-guidance plugin. When the plugin was enabled through a project's `.claude/settings.json`, uninstalling it from `/plugin` does not edit that checked-in file. It writes an override to her `.claude/settings.local.json` instead. The plugin stays off for her, and her teammates are unaffected.

She should read the dialog before confirming, because it also offers a second choice: uninstalling the plugin for everyone by removing it from the shared `.claude/settings.json`. That option suits a team lead retiring the plugin across the project.